**Rejecting forged OAuth callbacks before the token exchange**

An HTTP 403 response reading "CSRF detected" is what a request gets when its `state` differs from the value saved in `req.session.oauthState`, a sign of Cross-Site Request Forgery. No token exchange happens in that case. When the values are equal, the authorization code is sent with the PKCE verifier kept in the session, and both stored values are then removed:

```javascript
const code_verifier = req.session.pkceVerifier;
const tokens = await exchangeCode(code, code_verifier);

delete req.session.oauthState;
delete req.session.pkceVerifier;
```

This sequence is the `/callback` route of the state + PKCE example in the Zoom plugin, a partner-built plugin in Anthropic's knowledge-work-plugins GitHub repository.